**Customer-managed encryption keys for Claude with AWS KMS: scope and prerequisites**

A customer-managed encryption key (CMEK) is a key that an organization keeps with its own cloud provider and lets Anthropic use to protect Claude data. With AWS Key Management Service (KMS), the work has three parts: the key is created in AWS KMS, its key policy grants Anthropic access, and the key is then put to use in Claude Platform or Claude Enterprise. One group follows a different path. If the Claude Console sidebar reads **Account managed by AWS**, the separate CMEK procedure for Claude Platform on AWS applies.

Three organization-level conditions come first. CMEK has to be turned on for the organization, the Compliance API has to be on, and Anthropic has to have approved the organization for Access Transparency. The role needed in Claude depends on the product: Organization Admin on Claude Platform, and Owner or Primary Owner on Claude Enterprise.

Each product adds its own preparation. Claude Platform needs a workspace that retains data, and a new workspace is the better choice, since data that already exists remains under Anthropic's key. On Claude Enterprise, some features turn off or change under CMEK, and an owner should know which ones before starting.

AWS has two requirements. The person creating the key needs `kms:CreateKey` and `kms:PutKeyPolicy`, the permissions for creating keys and setting their policies. Where access to AWS KMS is restricted by IP address, that restriction must let Anthropic's outbound IP addresses through.